According to its Claude marketplace listing, the DualEntry plugin for Claude can look up any transaction by number and trace audit trails in a user's DualEntry accounting data. The plugin has six record tools: `get_record_by_number`, `get_record_detail`, `get_record_history`, `get_related_records`, `search_records` and `save_record`.